`mimeType` is an optional field of `ResourceTemplate` in the Model Context Protocol (MCP) schema, version 2026-07-28. It gives the MIME type for all resources that match the template. A server should include it only if every matching resource has the same type, so a template that covers resources of mixed types should leave it out.

```json
{
  "uriTemplate": "file:///{path}",
  "name": "Project Files",
  "mimeType": "application/octet-stream"
}
```